**Taking a user out of an RBAC group in Go**

When dropping a user from a role-based access control (RBAC) group with the Anthropic Go SDK, pass the user's ID as the positional string and not the group's ID. This differs from listing or adding members, where the group ID takes that slot. The request is DELETE /v1/organizations/rbac_groups/{rbac_group_id}/members/{user_id}, and the result is a `*anthropic.BetaDeletedRBACGroupMember`. The user ID and an `anthropic.BetaOrganizationRBACGroupMemberRemoveParams` value go to the beta method `client.Beta.Organization.RBACGroups.Members.Remove`.

```go
// removeParams is an anthropic.BetaOrganizationRBACGroupMemberRemoveParams
removed, err := client.Beta.Organization.RBACGroups.Members.Remove(ctx, userID, removeParams)
if err != nil {
	return err
}
```